**Q: My Google Sheet has several tabs. I think a CSV export from the Drive API only gives me the first one. Is that right?**

That's right. According to the Google Drive API v3 reference in the google-drive-api skill of Anthropic's claude-tag-plugins repository, exporting a Google Sheet as `text/csv` through `files.export` (`GET /files/{fileId}/export`) returns the first sheet only. CSV is one of six targets listed for Sheets. The other five are `text/tab-separated-values`, `application/pdf`, `application/zip` (HTML), `application/vnd.oasis.opendocument.spreadsheet` and `application/vnd.openxmlformats-officedocument.spreadsheetml.sheet`, which is the .xlsx format. You choose among them with the required `mimeType` param. For an .xlsx file, the request looks like this:

```
GET https://www.googleapis.com/drive/v3/files/{fileId}/export?mimeType=application/vnd.openxmlformats-officedocument.spreadsheetml.sheet
```